Priya runs analytics for a regional furniture chain. Her internal tool sends plain-English questions and a database schema to Claude and gets SQL back. Simple questions work, but she wants steadier results on the harder ones.

Few-shot learning fits her need. It means placing concrete input-output pairs in the prompt: a natural language question followed by the SQL that answers it. The Claude Cookbook guide "Text to SQL with Claude" (published September 23, 2024) improves its basic prompt this way, with pairs such as:

```
User: Who is the oldest employee?
SQL: SELECT name, age FROM employees ORDER BY age DESC LIMIT 1;
```

The pairs give Claude a better understanding of how to structure its response. This can make SQL generation more accurate and consistent, especially for more complex queries. Priya writes several pairs against her own tables and adds them between the schema and the user's question.